**`model`, `fallbackModel`, and `modelOverrides` persist beside the console**

`model`, `fallbackModel`, and `modelOverrides` in a computer's Claude Code managed settings stay in effect when Claude Code also applies Enterprise Admin Console settings. The console connection doesn't clear them. Check the model names they contain against the provider on the console's **Connection** page, and remove them from the managed settings if they belong to a different provider.